**`BetaTelemetryDestinationTestSuccess`**

`BetaTelemetryDestinationTestSuccess` is one of the two forms that `result` can take in the response of the Claude API's beta Test a Telemetry Destination endpoint, `POST /v1/organizations/telemetry_destinations/{destination_id}/test`. The object has `type: "success"`. It means that the telemetry destination answered the test span, named `anthropic.test`, with a 2xx status.

```json
{
  "type": "success"
}
```